Telling apart unavailable data, provisional figures and verified incidents in Google Analytics 4 is one task covered by the Claude plugin GA4 Skills by Automations.app. The same skill deals with realtime monitoring, daily/intraday data freshness, delayed processing and attribution revisions. In the plugin's listing it is called `ga4-freshness-realtime-triage`.